**Q: My Claude Sonnet 5.5 agent narrates a plan, makes lots of tool calls, then writes a long recap. Is there a knob for a leaner style?**

Lower the effort level with `output_config.effort`. Effort applies to all output tokens, so with tool use it shapes both the calls and the explanations around them. On models that support effort, Claude Sonnet 5.5 included, lower levels tend to fold several operations into fewer tool calls, call tools less often, go straight to action without preamble, and finish with a terse confirmation.

What you describe fits the higher levels, which might make more calls, explain the plan before acting, summarize changes in detail and write more comprehensive code comments. These are tendencies, not guarantees, and lower levels give up some capability in exchange for speed and cost.